**One MCP server, many customer workspaces. How does my Claude Code plugin pick the right one?**

Use an environment variable, placed either in a header or in the URL. Both multi-tenancy patterns come from the plugin-dev toolkit's MCP authentication reference. The header version sends a workspace ID next to the Bearer token:

```json
{
  "api": {
    "type": "http",
    "url": "https://api.example.com/mcp",
    "headers": {
      "Authorization": "Bearer ${API_TOKEN}",
      "X-Workspace-ID": "${WORKSPACE_ID}"
    }
  }
}
```

The URL version puts the tenant in the hostname:

```json
{
  "api": {
    "type": "http",
    "url": "https://${TENANT_ID}.api.example.com/mcp"
  }
}
```

Each user then sets personal values in the shell:

```bash
export WORKSPACE_ID="my-workspace-123"
export TENANT_ID="my-company"
```